A crop-advisory app serves farming cooperatives through Claude Platform, and two of them are dropping the extra safeguards arrangement. One will keep using the app, and the other is leaving for good. The developer wonders whether both cases need the same procedure.

Ending Enterprise Frontier Safeguards (EFS) for a customer involves the eligibility mark on the customer's user profile, and there are two ways to take it off. The platform can remove the mark and keep the profile, which suits the cooperative that stays. It can also delete the profile, which removes the mark along with it and suits the cooperative that leaves.

Either way, the customer's traffic must also move off EFS. One exception applies: if a cooperative will be served with zero data retention (ZDR), its mark stays, because the same mark covers ZDR.